At a bike-rental shop, Jonas built a helper that returns available bikes as tidy data records with no sentence attached. His app reads the records fine, but what goes back to Claude is empty.

The helper is a Model Context Protocol (MCP) server, and the records are in the result's `structuredContent`, data an application can use directly. A converter that only walks `result.content` misses them. The MCP client tutorial for TypeScript (TypeScript MCP SDK 2.0.0 or higher) adds a fallback: when a result has structured content and no non-empty text block, the data is sent to the Anthropic Messages API as JSON text.

```typescript
if (
  result.structuredContent !== undefined &&
  !result.content.some((block) => block.type === "text" && block.text !== "")
) {
  content.push({
    type: "text",
    text: JSON.stringify(result.structuredContent),
  });
}
```

If Jonas's server later includes real text in its result, this branch is skipped and the JSON is not added.